The trust prompt in Claude Code comes before mods. When a user opens an interactive session in a directory they have not yet trusted, Claude Code loads no mod until the user has answered the prompt. A mod is a plugin that runs code inside Claude Code with the permissions of the user who installed it, and this ordering applies to interactive sessions.